**The design team lost the company-wide plugins**

After Luis gave his agency's design group its own plugin marketplace in the Claude Desktop configuration, the designers reported that the marketplaces everyone else uses were gone. His first idea was to copy the company list into the group's entry by hand.

What he saw is the default behavior. In the Admin API's `desktop_config` document, each entry under `group_settings` has a `group_id` and a `config`. A `plugins.marketplaces` list in that entry's `config` replaces the organization-wide list for the group.

The entry's optional `adds` field changes this. To give the group the marketplaces from both lists, Luis adds this to the design group's entry:

```json
"adds": ["plugins.marketplaces"]
```

He then POSTs the document to `https://api.anthropic.com/v1/organizations/desktop_config`. A write replaces the whole document, so he sends all of `config`, `status`, and `group_settings`, including the parts that haven't changed.